**Only the first mismatch matters**

A coding agent on the Claude API starts paying for full cache writes each turn, and its owner wants the exact spot where the prompt changed. That spot is the first divergence within the region two successive requests have in common; later mismatches sit behind it and are already uncached. Reaching it takes full JSON request bodies from a run of back-to-back calls, cleaned of `cache_control` breakpoint markers and compared pair by pair: first with second, second with third. This technique is called payload diffing.